An IT technician at a design studio keeps an inventory of every add-on that staff use with Claude, with a column for what each one can do. A designer has asked for the plugin that automates tasks on a Mac, and the technician needs to know how many tools to write down.

For the Control your Mac plugin on the Claude marketplace, the entry is one line long. The plugin provides a single tool, named `osascript`. That tool matches the plugin's stated purpose, which is to execute AppleScript commands using `osascript` and so automate tasks on macOS systems.

The technician can confirm this at claude.com/marketplace/plugins/control-your-mac, where the list headed "Tools" contains `osascript` and no other name.